**Environment allowlist for stdio servers in MCP Inspector v2**

A stdio MCP server is a local process that MCP Inspector v2 starts with your user's privileges. The Inspector does not pass its own environment through. The server receives its configured `env:` plus a short allowlist, which on macOS and Linux is `HOME`, `LOGNAME`, `PATH`, `SHELL`, `TERM` and `USER`. A secret-store encryption key in `MCP_INSPECTOR_SECRET_KEY` is thus not handed over directly. The allowlist is hygiene, not isolation: the server can open `secrets.json`, read `oauth.json` and your catalog, and usually read the Inspector's environment through `/proc/<pid>/environ`.